**All our machines export `AWS_REGION` for unrelated tooling. Will that silently send my `ant` commands to Claude Platform on AWS?**

It won't. `AWS_REGION` alone does not make Anthropic's `ant` CLI select Claude Platform on AWS. Any one of three things does select it:

- the AWS workspace ID, from `ANTHROPIC_AWS_WORKSPACE_ID` or `--aws-workspace-id`
- the `--aws-region` flag
- an AWS API key, from `ANTHROPIC_AWS_API_KEY` or `--aws-api-key-stdin`

Notice the asymmetry: the region passed as a flag counts, while the region variable by itself doesn't. The same rule applies when you do want AWS, so a region variable needs a workspace ID beside it. AWS support requires `ant` 1.42.0 or later, and higher-ranked credentials such as `ANTHROPIC_API_KEY` still win if present.